**Why a desktop agent's run ends on an oversized image**

A run that stops because the Claude API rejected a screenshot points to an image larger than the model allows. Long sessions face a tighter bound, because once one request holds more than 20 images, each image must meet a stricter limit. Anthropic's Python and TypeScript SDKs won't shrink anything for you; they don't even inspect the image. Do the scaling in the `screenshot` and `zoom` methods of your driver, the subclass of the beta computer use class `BetaAbstractComputerToolset20260801`.